An organization with an Anthropic commitment may be able to apply part of it to a software supply chain security purchase. Two conditions shape the arrangement: the customer has to be eligible, and it is a portion of the commitment that goes toward the purchase. One product sold through Claude Marketplace on these terms is Chainguard.